**Halfway through creating our Claude key in the KMS console, and it's asking for key administrators and key users. Who do I tick? Will I lock us out if I pick nobody?**

Pick nobody. The key policy for customer-managed encryption keys (CMEK) already gives your AWS account full admin control, so no key administrators are needed. On the usage permissions step, select no key users and add nothing under **Other AWS accounts**, because the policy already grants the access that's needed.

At **Edit key policy**, click **Edit**, replace the whole policy with your CMEK key policy and click **Next**. Then click **Finish** on the Review step. Open the new key under **Customer managed keys** and copy its ARN for whoever adds the key in Claude Platform or Claude Enterprise.